The Amplitude connector is listed in the Claude marketplace on claude.com. It lets users search, access and get insights on their Amplitude data. According to the listing, it works by connecting AI workflows to Amplitude's platform, which covers behavior analytics and experimentation. The marketplace page summarizes the connector in one line: "Search, access, and get insights on your Amplitude data".